A travel-planning app built on Claude has stalled on its eval, and the engineer wonders whether to stop making single edits and fill many gaps together. Before doing so, he needs evidence that the failures have the right shape.

In `/claude-api hillclimb`, that bulk move is called a breadth pass: minimal coverage drafted in parallel for every uncovered dimension and applied at once. It fits when categorizing the remaining failures shows two things. First, about a dozen dimensions each contribute two or fewer failures. Second, none of them has coverage in the artifact being tuned.

His categorization finds twelve topics, including ferry schedules, pet rules and luggage storage, each behind one or two misses and all absent from the prompt. Both conditions hold. Had the content existed but gone unreached, the failures would be structural, and reorganizing the artifact would be the fix.